At a small manufacturer, engineer Oluwaseun connected a parts-database MCP server to Claude Desktop on 3P, typing the sign-in endpoints in by hand as `authorizationUrl` and `tokenUrl`. He finds that the app never asks for a refresh token.

A refresh token is requested through the `offline_access` scope. Browser sign-in adds it when the identity provider lists it in `scopes_supported`, but with `authorizationUrl` and `tokenUrl` the app reads no such list. Turning `oauth.appendOfflineAccess` On in the `managedMcpServers` entry requests `offline_access` even when it is not listed. He should use On only if his provider accepts that scope.

```json
"oauth": {
  "clientId": "<client-id>",
  "authorizationUrl": "https://sso.example.com/authorize",
  "tokenUrl": "https://sso.example.com/token",
  "scope": "parts.read",
  "appendOfflineAccess": true
}
```

Setting `scope` matters: if neither `scope` nor the MCP server names a scope, the app adds nothing.